An AI assistant can hand a student answers, or it can coach the student toward them. The AI Fluency for Students course on Claude Academy wants students to steer the assistant into the second role, so that it behaves as a tutor or coach instead of an answer-giver. Among the course's 4Ds (Delegation, Description, Discernment and Diligence), this steering is what Description means in a learning context.